**Can I get names and emails along with Claude Enterprise limits, or only user IDs?**

*Managers reading my report won't recognize `user_01...` strings.*

Names and emails are included. In the Spend Limits API, `GET /v1/organizations/spend_limits/effective` returns an object with a `data` array, one row per current member, and a `next_page` cursor such as `"page_..."`. Each row identifies its member through `scope` and through an `actor` object:

```json
"scope": { "type": "user", "user_id": "user_01AbCdEfGh" },
"actor": {
  "type": "user_actor",
  "user_id": "user_01AbCdEfGh",
  "name": "Jane Smith",
  "email_address": "jane@example.com",
  "deleted": false
}
```

Use `actor.name` and `actor.email_address` for display. The call requires the `read:spend_limits` scope, and you keep paging until `next_page` is `null` to cover everyone.